**Timeline: AI-Powered Artifacts in the Claude App, June to October 2025**

Artifacts are the apps, tools and games that Claude creates from a user's description in conversation. Anthropic announced a major change to them in mid-2025 and then added three dated updates to that announcement.

**June 25, 2025.** Anthropic introduced two things together. The first was a dedicated space in the Claude app for viewing artifacts. The second was the ability to embed AI capabilities directly into an artifact, which turns it into an interactive, AI-powered app. The embedding capability was offered in beta. Users reached the new space from the app's sidebar, and the announcement listed it as available to Free, Pro, Max and Ultra users.

**July 21, 2025.** The first update to the announcement noted availability on the iOS and Android apps.

**July 31, 2025.** Ten days later, a second update noted availability on Team and Enterprise plans, neither of which appeared in the June list of users.

**October 21, 2025.** A third update stated that "Artifacts now support MCP and persistent storage."

Each update concerned a different kind of change. The July 21 note was about the mobile apps, the July 31 note was about plans, and the October note was about what artifacts themselves support. The order is mobile apps first, Team and Enterprise plans second, and MCP with persistent storage last.